Verifying the statutes and provisions that a demand letter relies on is the user's job when the letter is triaged with Anthropic's claude-for-legal litigation-legal plugin. Claude's part is to flag those citations so the user can check them, and it is told not to try validating the law on its own. The rule sits under the legal-basis item of the merit assessment in the plugin's `/demand-received` skill.